**Writing a memory size that Claude Code can read**

A value like `4e9` gets ignored when you use it as the memory cap for Claude Code's Bash, PowerShell, and Monitor commands, because Claude Code can't read it as a size. Write a byte count, or a number followed by `K`, `M`, `G`, or `T`, such as `4G`. To disable the cap on purpose, use `none`, `no`, `false`, `off`, or `0`. These rules govern `CLAUDE_CODE_TOOL_MEMORY_LIMIT`, which works on Linux and WSL from v2.1.233.